`execution_identity` on an agent and `backend` on a memory store were create-only fields in the Amazon Bedrock support that version 2.15.0 of the Anthropic CLI (`ant`) added to `ant apply` on 2026-12-01. With `--bedrock-region` in use, `ant apply` sent each field only when it created the agent or the memory store, and it refused a change to either one.